**What kind of object comes back when I fetch a tunnel certificate with the Claude API?**

*Quick one: what's the return type called, and what sort of certificate does it describe?*

You get a `BetaTunnelCertificate` object, which represents a CA (certificate authority) certificate attached to a tunnel. That is what the Get Tunnel Certificate endpoint of the Claude Tunnels API returns when you call `GET /v1/tunnels/{tunnel_id}/certificates/{certificate_id}` with the tunnel's ID and the certificate's ID.

Since the Tunnels API is in research preview, the call needs the `anthropic-beta: mcp-tunnels-2026-06-22` header. The API may also change without a deprecation period, which is worth remembering if your code depends on this object.